After two years on the Claude API, an airline crew-rostering vendor is adding deployments on Claude Platform on AWS and on Claude Models on Google Cloud (Anthropic managed). The migration plan says to issue one key per project area and to run the existing admin script unchanged.

Both lines need revising. On the Claude API, a Developer API key's type and scope decide which workspace (project area) a request runs in. Those key types don't apply on these two platforms, where the request itself names the workspace. On Claude Platform on AWS it does so in the `anthropic-workspace-id` header, and on Google Cloud in the base URL. The cloud provider's IAM controls who can call the API in a workspace. The admin script changes too: Admin API calls that manage workspaces use the platform's base URL and credentials instead of a Console Admin API key.